Whether to sign, fight for a term first, or walk is the Bottom line at the top of the template for a SaaS agreement review. AI and machine learning rights follow, then findings on auto-renewal, price escalation, data exit, SLA, subprocessors and service changes. Business owners should read data exit, and SLA is skipped for services that are not business-critical. The auto-renewal entry gives the renewal and cancel-by dates, price mechanism, playbook fit and renewal-tracker flag. This template belongs to saas-msa-review in Anthropic's claude-for-legal repository, which places SaaS findings after standard playbook checks in the vendor-agreement-review memo, where the privilege header already exists.